Dmitri, a build engineer, has written down what his new Claude Code agent should do. His remaining question is what to type to Claude so that he gets a configuration he can copy, without commentary around it.

The plugin-dev plugin's AI-Assisted Agent Generation Template, in Anthropic's anthropics/claude-plugins-official repository, supplies the exact wording in Step 2:

```
Create an agent configuration based on this request: "[YOUR DESCRIPTION]"

Return ONLY the JSON object, no other text.
```

Two things have to be in place. The message is sent to Claude with the agent-creation-system-prompt loaded, and `[YOUR DESCRIPTION]` is replaced with the agent requirements. Dmitri pastes his notes between the quotation marks and leaves the last line unchanged, since that line asks for the JSON object and nothing else. He then converts the JSON into a file named `agents/[identifier].md`.